Vulnerable database queries (SQL injection), client-side script injection (cross-site scripting, or XSS), access control issues (authentication and authorization flaws), weak data validation and sanitization (insecure data handling), and known issues in third-party packages (dependency vulnerabilities) are five patterns that Claude Code's automated security reviews look for. The list is the same for both ways of running a review: on demand with `/security-review` in a Claude Code session, and automatically on pull requests with the GitHub action. Manual code review should continue alongside either one.